A gym's membership coordinator designs her emails on a wide monitor, sends everyone identical text and has never compared two versions. The email practices in the `content-creation` skill of Anthropic's marketing plugin (repository anthropics/knowledge-work-plugins) point to several changes. The skill advises working mobile-first, on the grounds that most email is read on mobile. It recommends personalizing where possible by name, company or behavior. Its instruction is to "Test everything", and it names subject lines, send times, CTA copy and layout, where CTA means call to action. Subject lines should create urgency or curiosity or state clear value. Each email carries one primary CTA that is visually distinct. Body copy stays scannable through bold key phrases, short paragraphs and bullet points.